`imports` is the part of `history-import-status.json`, the migration status file of Claude Desktop 4.16336.0 and later, that holds the entries. Claude adds one when a Claude account signs in to your organization in that Windows, macOS, or Linux user account. Every entry gives its `account` and `organization` IDs in lowercase. Check the entries whose `organization` is your organization ID. With no such entry, the user hasn't signed in to your organization yet, Anthropic has paused the migration to Claude Enterprise, or something prevented the migration from running.